A SQL analytics copilot on Claude Fable 5.2 keeps hitting 400s on long chats, although its request builder was audited and only ever appends messages. Claude Fable 5.2 enforces the preserved-thinking check for every account: a replayed `thinking` block must match the `system` prompt, `tools` array and earlier `messages` recorded in its signature. Any code that alters one of those three parts between two requests of one conversation can cause the mismatch.

A preserved-thinking migration therefore covers more than the request builder. The audit extends to compaction or truncation, reminder or context injection, media handling, plugin or MCP connection, sub-agent transcripts and model switching. For this copilot, a database plugin that connects mid-chat and grows the tool list belongs in scope, as does a size cap that drops old chart images.